**Worked example: reading five numbers off a nutrition label**

A developer has `nutrition_label.png` and wants its figures as named fields. The Claude Cookbook recipe "Using vision with tools" (May 15, 2024) solves this with the Claude API in Python by pairing vision, Claude's ability to take images as input, with a custom tool whose input fields hold the extracted data.

*The image.* The PNG is supplied inside a user message as a content block, where `base64_string` is the file's contents encoded as base64 text:

```python
{
    "type": "image",
    "source": {"type": "base64", "media_type": "image/png", "data": base64_string},
}
```

*The tool.* It is called `print_nutrition_info` and described as "Extracts nutrition information from an image of a nutrition label". Its schema declares five properties of type `integer` and marks every one as required: `calories`, `total_fat`, `cholesterol`, `total_carbs` and `protein`.

*The result.* The recipe sets its model to `claude-opus-5-5` and shows this printed output for the sample label:

```
=======Claude Wants To Call The print_nutrition_info Tool=======
{'calories': 200, 'total_fat': 15, 'cholesterol': 30, 'total_carbs': 30, 'protein': 5}
```

The second line is the input of Claude's tool call, printed as it arrived.

*Interpreting it.* Units come from the property descriptions in the schema, each of which is stated per serving. The label therefore yields 200 calories, 15 grams of total fat, 30 milligrams of cholesterol, 30 grams of total carbohydrates and 5 grams of protein. The two values of 30 are different quantities, because `cholesterol` is described in milligrams and `total_carbs` in grams.